An aquarium-care app rents a small virtual machine whose only job is to run the water-chemistry scripts Claude writes, copy the printed output, and post it back as a follow-up message. The developer is tired of patching that machine.

The code execution tool on the Claude API removes the need for it. It is a server-side tool, which means the API carries out every command Claude issues in a secure, sandboxed container and hands the output to Claude before the same request ends. The app runs none of that code and builds no `tool_result` blocks for it.

```python
tools=[{"type": "code_execution_20250825", "name": "code_execution"}]
```

One case breaks the single-request pattern. When Claude also calls a client tool (one the app runs itself) alongside code execution, the code's result waits for a later response, which comes after the app returns `tool_result` blocks for its own tools.